**Worked example: sorting four end customers for ZDR**

Suppose a platform on Claude Platform plans to offer zero data retention (ZDR) to its own customers, called end customers, on a model covered by Anthropic's eligibility check. Anthropic has approved the platform's eligibility criteria in writing. The platform prepares a list of end customers with each company's legal name and primary domain, applies the criteria to each one, and records the criteria, the date, and the result.

- **Company A** has a direct agreement with the platform and meets the approved criteria. It is eligible. When the platform marks it, the type is set to `policy`.
- **Company B** has a direct agreement but doesn't meet the criteria. The platform matches it against Anthropic's eligibility list on its own systems and finds it there, so B is eligible.
- **Company C** has a direct agreement, misses the criteria and isn't on the list. The platform doesn't start serving it with ZDR and uses standard data retention for it on this model.
- **Company D** is on the list but has no direct agreement with the platform. It isn't eligible, because the agreement is required on either path.

Next, the platform separates the traffic of A and B from the rest. If it does so by workspace, it needs Legacy ZDR. Marking A and B as eligible requires a user profile for each, so the profiles are created before the marking.

Had Anthropic not approved any criteria in writing, the platform would have gone to the eligibility list for all four companies.